Migrations finished in days instead of months is the result Anthropic's case study credits to an agentic delivery system that puts hundreds of Claude instances to work in parallel. That system is Caylent Accelerate™. Its builder, Caylent, is a cloud consultancy based in North America that holds AWS Premier Tier Services Partner status and serves more than 1,200 customers who build and run systems on Amazon Web Services.